`_sort` is a FHIR search modifier that sorts results by field, according to the pagination reference of the `fhir-developer` skill in Anthropic's Claude for Healthcare plugin. Placing a `-` prefix before a field name makes the order descending. The reference's example names two fields, separated by a comma, and puts the prefix on `date` while leaving `name` without it:

```
_sort=-date,name
```